The clinical-trial-protocol skill in Anthropic's anthropics/life-sciences repository names three kinds of consent documents: an informed consent form (ICF) for adults, assent for minors if participants under 18 are included, and optional consents for future specimen or data use and for genetic research. The form is signed and dated by the participant or their legally authorized representative (LAR) and by the person obtaining consent. The original stays in study records, the participant receives a copy, and consent is documented in the medical record.